Prompts for a trivia-night question writer were tuned on `claude-sonnet-4-6`. Now that the developer wants to turn it into an agent that runs tools on her own server, she worries that she must switch models first.

She can keep it. Claude Managed Agents, in beta on the Claude API and Claude Platform on AWS with the header `managed-agents-2026-04-01`, supports `claude-sonnet-4-6`. Supported model IDs also include `claude-opus-4-8`, `claude-opus-4-7`, `claude-opus-4-6`, `claude-opus-4-5-20251101` and `claude-haiku-4-5-20251001`. The last two carry a date suffix as part of the ID.

If she wants to compare other options later, `claude-fable-5-2`, `claude-mythos-5-2`, `claude-opus-5-6`, `claude-sonnet-5-6` and `claude-haiku-5-5` are among the supported models as well.